`patch_artifacts.py`, the Claude Security plugin's script for writing suggested patches in Claude Code, fences the report directory with a `.gitignore` file when the directory lacks one. The file contains a single pattern:

```
*
```

Its purpose is to make sure that a stray `git add` never sweeps a suggested patch into a commit.